What async tools fix on the Claude Messages API is a conversation held up by its slowest tool. With ordinary results, a model such as Claude Opus 5.6 receives nothing until the slow tool returns, not even the output of quicker tools it called at the same time, and a short question from the user can sit for minutes. The feature, stable on select models, lets the application answer the slow call immediately. Claude then continues working, and the application sends the tool's outcome when it's ready.